Because the TRES API updates a wallet it already has instead of duplicating it, re-submitting a known wallet is not treated as a failure during on-chain onboarding. The row gets a yellow warning, not an error, and its text reads "Exists (ID: XXXXX)", with the ID of the matching Tres record in place of the Xs. Claude applies this label when following the `tres-wallets-upload` skill in the TRES Finance plugin for Claude Code.